The `message` field inside a Compliance API `error` object is text that describes the failure. Its wording is stable enough to copy into a runbook, but it might be reworded over time, so it is the wrong field for code to match on. Handlers should use the HTTP status code and `error.type`, which are part of the API contract. The message serves as a last resort only for the few responses that share a status and type and carry no `error.details.error_code`.